The night before a training session, a data analyst with a new laptop wonders what he has to install. The session is Eval-Driven Agent Development, the slide-deck agent workshop in the GitHub repository anthropics/cwc-workshops.

It requires four things: Node.js 22 or later, the `ant` CLI (a command-line tool) 1.6.0 or later, Docker, and `ANTHROPIC_API_KEY` set in the environment. The README gives these checks:

```bash
node --version    # should be v22.x or higher
ant --version
docker ps         # should not error
```

He can also ask Claude to set up the repository. The workshop's CLAUDE.md, its instruction file for Claude, says to confirm those prerequisites and offer to install any that are missing. For Docker, Claude is told to point him to the installation website. Setup stops short of deployment: the file says "Do not deploy the resources yet."